**Why an AI assistant is polite, helpful and cautious**

When an AI model answers courteously, tries to be useful or treads carefully around a risky request, those habits were put there by training, one layer at a time. They did not appear through emergent magic. Every training stage shapes the system's dealings with a user in particular ways that can be predicted. Claude Academy's course on AI capabilities and limitations calls these traces fingerprints.